**Q: I'm new to the Compliance API and saw an activity that seems to come from a phone rather than a person. It has fields called `kid_hash` and `external_client_id`. What am I looking at?**

Those two fields belong to the actor type `attested_device_actor`. An actor is the party that performed an activity in the records returned by `GET /v1/compliance/activities`, and this type stands for an attested mobile device that was authenticated via Apple App Attest.

The object carries `external_client_id` and `kid_hash`, both required strings. It can also include `ip_address` and `user_agent`, but these two are optional and can be null, so don't depend on them. To recognize such a record reliably, check whether the actor's `type` field equals `attested_device_actor`.